Depending on the model, a reasoning summary from the Claude Messages API either streams while Claude thinks or shows up only after the reasoning is over. In the second case the client waits first, and whatever thinking deltas it receives in the meantime hold no text. Two models that follow this later timing are Claude Sonnet 5.6 and Claude Opus 5.6, when a streaming request sets `display: "summarized"` in the `thinking` parameter. The events to watch for the summary are `thinking_delta` events.